**Incremental caching of a conversation**

Incremental caching is the multi-turn prompt caching pattern in the Claude Cookbook tutorial (August 14, 2024) for the Claude API. On every request, the text block of only the most recent user turn gets `cache_control`, and the other turns are sent unchanged. This marker is the cache breakpoint, and it moves forward as the conversation grows. In the Python code, `turn` is the stored latest user message:

```python
{
    "role": "user",
    "content": [
        {
            "type": "text",
            "text": turn["content"][0]["text"],
            "cache_control": {"type": "ephemeral"},
        }
    ],
}
```